**How to run your first `mcpdo` session**

`mcpdo` is an experimental command-line client for Model Context Protocol (MCP) servers. You connect once, and the connection stays open for later commands from any shell, in the way `ssh-agent` keeps keys loaded.

**1. Get the command.** `mcpdo` ships next to `mcp-inspector` as a second bin of `@modelcontextprotocol/inspector`. Install the package globally, or run it through `npx -p`:

```bash
npm install -g @modelcontextprotocol/inspector
mcpdo --help

# or without installing
npx -p @modelcontextprotocol/inspector mcpdo --help
```

**2. Find a server and connect.** The catalog is the file of saved server entries. List it, then connect an entry:

```bash
mcpdo servers/list
mcpdo connect my-server
```

**3. Work against the connection** by prefixing each command with its name:

```bash
mcpdo @my-server tools/list
mcpdo @my-server tools/call echo message:=hi
mcpdo @my-server resources/read file:///tmp/notes.txt
```

**4. Check what is open, then close it:**

```bash
mcpdo connections/list
mcpdo disconnect my-server
```

Steps 2 and 4 use two listings that answer different questions. `servers/list`, like `servers/show <name>`, reads catalog entries from disk and tells you what you could connect. The `connections/*` commands report what the background daemon holds open right now.

For anything beyond these steps, `mcpdo help` or `mcpdo <command> --help` prints the complete, authoritative list of commands and flags.